Two Opus models and two Sonnet models make up the Azure-hosted list for cheaper retries after a refusal: Claude Opus 5.5 and Claude Opus 5, then Claude Sonnet 5.6 and Claude Sonnet 5.5. An application that caches a long system prompt and writes its own retry on Microsoft Foundry (hosted on Azure) works within those four. The feature is fallback credit, offered there in beta through the Messages API.